Route setters at a climbing gym coordinate in Slack, and the gym's developer wants an agent to post there as Alice, the head setter. His first draft tried to put her token in the agent's definition beside the Slack server address.

With Claude Managed Agents, the agent declares an MCP server without auth, and the auth goes in a vault, a credential store attached to sessions. A vault can hold an OAuth credential for an MCP server such as Slack's. The Go call is:

```go
credential, err := client.Beta.Vaults.Credentials.New(ctx, vault.ID, anthropic.BetaVaultCredentialNewParams{
    DisplayName: anthropic.String("Alice's Slack"),
    Auth: anthropic.BetaVaultCredentialNewParamsAuthUnion{
        OfMCPOAuth: &anthropic.BetaManagedAgentsMCPOAuthCreateParams{
            MCPServerURL: "https://mcp.slack.com/mcp",
            AccessToken:  "xoxp-...",
            // ExpiresAt and Refresh go here
        },
    },
})
```

`Auth` is a union, and its `OfMCPOAuth` variant points to `BetaManagedAgentsMCPOAuthCreateParams`. The credential's `DisplayName` is wrapped in `anthropic.String`.